**Starting a worker that sees only its prompt**

Checking ten claims independently calls for ten workers, each with nothing in its context except the prompt it was handed. A Claude Code dynamic workflow script, written in JavaScript, creates each such subagent with a call to `agent(prompt, options)`. When a worker must return a structured verdict, a JSON schema goes in the options. The same options can give that subagent a label, assign it a phase, or choose the model it runs on.